**Picking the Node.js binary for the Claude Code subprocess**

Because the Claude Agent SDK works by launching Claude Code as a subprocess, it needs a Node.js binary for that launch. By default the TypeScript SDK uses `"node"`. A developer who wants the subprocess to use the same runtime as the calling program supplies `process.execPath` as the path:

```typescript
options: {
  executable: process.execPath
}
```

This setting is the `executable` option, one of the fields in the `options` object of `query()`.